Hana is a data analyst working in a Python notebook. She wants to send an agent one question, keep everything it does along the way, and then display just the final answer. The Claude Agent SDK's `ClaudeSDKClient` fits, and the Claude Cookbook's observability agent notebook (September 12, 2025) uses the same loop in its examples:

```python
from claude_agent_sdk import ClaudeAgentOptions, ClaudeSDKClient

prompt = "Explain what a CI workflow is in two sentences."
messages = []
async with ClaudeSDKClient(
    options=ClaudeAgentOptions(model="claude-opus-5-5")
) as agent:
    await agent.query(prompt)
    async for msg in agent.receive_response():
        messages.append(msg)

print(messages[-1].result)
```

The `async with` block opens the client, `agent.query()` sends the prompt, and `agent.receive_response()` yields the messages that she collects in a list. The final answer is the `result` attribute of the last message. To reach an external system such as GitHub, Hana adds `mcp_servers` to the options.